Cache write rates and the batch discount are Claude API pricing multipliers, meaning factors that scale the base price for certain kinds of usage. Figures quoted for them, such as a 1.25x default cache write, a 2x write for the 1-hour cache duration, or 50% off for batch, were current when written and can change. Before calculating a savings ceiling, which is the most that a given cost lever could save on a workload, confirm each multiplier against the current Pricing page. If the page shows a different number, the page's number is the one to use.